`claude-haiku-5-5` identifies Claude Haiku 5.5, the model that risk detection needs in self-hosted Claude Managed Agents. Risk detection checks the recent sessions of selected agents and reports risks. Before you turn it on, Claude Haiku 5.5 has to be available at your inference provider, and the inference credential that the server uses must be able to call that model.